**Q: I already have hooks working in a Claude Code settings file. Do plugins use a different format that I'll need to learn?**

The format carries over. A Claude Code plugin keeps its hook configuration in `hooks/hooks.json` under the plugin root, which is the plugin's own directory. That file has a top-level `"hooks"` key, and the value of that key has the same shape as `hooks` in a settings file. Whatever structure you wrote under `hooks` in settings goes under `"hooks"` in the plugin's file.

Watch the location. The file belongs at `hooks/hooks.json`, next to the `.claude-plugin/` folder. Only `plugin.json` goes inside `.claude-plugin/`, and components saved in that folder, hooks included, don't load.